Diego maintains an admin dashboard in Go for a university research office. He has the ID of one add-on in the office's Anthropic organization and needs a detail screen that shows the record and saves edits. His hand-written HTTP helper assumes that edits use PATCH.

The Anthropic Go SDK (anthropic-sdk-go) supplies both operations for organization plugins in beta. `client.Beta.Organization.Plugins.Get` calls GET /v1/organizations/plugins/{plugin_id}. `client.Beta.Organization.Plugins.Update` uses the same path, and its HTTP method is POST.

```go
// getParams is an anthropic.BetaOrganizationPluginGetParams
current, err := client.Beta.Organization.Plugins.Get(ctx, pluginID, getParams)

// updateParams is an anthropic.BetaOrganizationPluginUpdateParams
updated, err := client.Beta.Organization.Plugins.Update(ctx, pluginID, updateParams)
```

Each method takes the context, the plugin ID as a string and a params value. Both return `*anthropic.BetaPlugin`, so a single rendering function on Diego's screen can display either result.